**We'd like another service, or one of our other workflows, to kick off Claude through an API call instead of someone typing a comment. Did the Claude Code GitHub Action roadmap cover that?**

It covered exactly that case as a planned feature. The roadmap to `v1.0`, written during the beta and kept as ROADMAP.md in anthropics/claude-code-action, listed support for two GitHub events, `workflow_dispatch` and `repository_dispatch`. The purpose given was to dispatch Claude on events triggered via API from other workflows or from other services. The item is not among the two that are struck through, and the roadmap as a whole was described as subject to change based on user feedback and development priorities.